# Decision guide: which Claude Code feature addresses a large-repository cost?

Large repositories cost Claude Code in two separate ways: what Claude reads into context, and what gets written to disk. Match the problem to the feature.

| Problem | Feature |
| :- | :- |
| Many file reads and grep calls to find where a symbol is defined or used | A code intelligence plugin |
| CLAUDE.md files from packages you never work in | `claudeMdExcludes` |
| Claude opening checked-in vendored or generated code | `Read` deny rules |
| Changes should stay apart from the main checkout | The `--worktree` flag |
| Worktrees start slowly or take too much space | `worktree.sparsePaths` |
| `node_modules` duplicated across worktrees | `worktree.symlinkDirectories` |

**When the cost is reading.** A code intelligence plugin gives Claude a language server, which lets it go straight to definitions, list references, and see type errors without scanning the tree. There is no need to pick between it and the two filters. `claudeMdExcludes` and `Read` deny rules keep irrelevant content out, and code intelligence stops Claude from reading through the remainder to find a definition.

**When the cost is disk.** Passing `--worktree` starts the session in a new git worktree, isolating its changes, but the default is a checkout of the entire repository. Choose `worktree.sparsePaths` to narrow it. The setting uses git sparse-checkout to write the directories you list, given relative to the repository root, plus root-level files. Worktrees then start faster and occupy less space. If a large directory would be repeated in every worktree, add `"symlinkDirectories": ["node_modules"]` beside `sparsePaths` under the `worktree` key in `.claude/settings.json`. Each worktree's `node_modules/` becomes a symlink to the main repository's copy.